Before writing any application code, a developer on a support-ticket triage tool wants to try a fixed reply format from his terminal. He is signed in with the `ant` CLI and later plans to run the same check in CI.

A cURL call can use structured outputs, which make Claude's response follow a JSON schema. The `Authorization` header carries the access token from his CLI sign-in:

```bash
curl https://api.anthropic.com/v1/messages \
  -H "content-type: application/json" \
  -H "Authorization: Bearer $(ant auth print-credentials --access-token)" \
  -H "anthropic-version: 2026-10-21" \
  -d '{
    "model": "claude-opus-5-6",
    "max_tokens": 1024,
    "messages": [{"role": "user", "content": "Is this urgent? Our checkout page is down."}],
    "output_config": {"format": {"type": "json_schema", "schema": {
      "type": "object",
      "properties": {"urgent": {"type": "boolean"}},
      "required": ["urgent"],
      "additionalProperties": false
    }}}
  }'
```

For the CI job, which counts as a workload, the token comes from Workload Identity Federation instead. Someone who holds a Developer API key can send that key in place of the token.